Mei, a graduate student, built an MCP server so that Claude has a tool for reserving time on her lab's microscope. She wrote a careful explanation for oversized requests, yet that wording never reaches Claude. Her code reads:

```python
raise ValueError("Sessions can't exceed 4 hours. Request a shorter session.")
```

The type of error is the cause. In version 2 of the MCP Python SDK, an ordinary Python exception such as `ValueError` sets the result's `isError` field to true, which marks the call as failed, but it does not send the error message. Claude is left to guess what went wrong.

Her wording can stay as it is, and only the exception class changes:

```python
from mcp.server.mcpserver.exceptions import ToolError

# Inside the reservation tool:
raise ToolError("Sessions can't exceed 4 hours. Request a shorter session.")
```

`ToolError` sets `isError` to true and also delivers the message to Claude.